An independent developer has written up an idea for the Model Context Protocol (MCP) specification. He wants the Core Maintainers to look at it, and he worries that he has missed an annual submission window.

Proposals reach review through the SEP review queue at https://voting.modelcontextprotocol.io/p/seps, where a SEP is a proposal for the specification. The queue accepts submissions year-round, so there is no submission window to miss. Submissions to the queue are made by a working group lead or a Core Maintainer. Since he is neither, he needs someone in one of those roles to submit his proposal. Sponsorship, submission and finalization follow the SEP workflow.

Getting into the queue comes with a limit he should plan around: submitting a proposal does not guarantee review time, and it does not guarantee inclusion in a release.